**Q: What do I need before starting the Claude Academy Bedrock course?**

"Claude with Amazon Bedrock" lists three prerequisites:

- Proficiency in Python programming.
- Basic knowledge of handling JSON data.
- An AWS account with Bedrock access.

The bar differs between the two skills: Python calls for proficiency, while a basic level is enough for JSON. On the account side, having an AWS login is only part of the requirement, because the account also has to have access to Amazon Bedrock. The course teaches you to use Claude models through the AWS Bedrock API, so check that access before your first lesson.